# Design note: operating a Claude apps gateway and self-hosted runners on Claude Code 2.1.359

This note covers four additions in Claude Code 2.1.359 (January 5, 2027) for teams that run a Claude apps gateway or a self-hosted runner for Claude Code sessions.

## Idle sessions on the runner

Two runner flags decide when an unused session is released: `--startup-timeout-min` and `--release-idle-session-min`. Without further configuration, a session that is re-opened with nothing to run is released at `--startup-timeout-min`. The release added `--ready-idle-counts-as-idle`, which keeps such a session until `--release-idle-session-min` instead. Use the flag when a re-opened session that is waiting for work should follow the idle limit.

## Incomplete cleanup on the runner

The runner deletes a session's files, and that deletion may not always finish. The release added a log warning that names the files the runner meant to delete but that may still be on disk. Because the warning lists them, an operator can check for those files directly.

## Bedrock upstreams on the gateway

The gateway gained a startup warning for one specific combination: the environment sets `AWS_USE_FIPS_ENDPOINT=true`, and an Amazon Bedrock upstream has no `base_url`. Both conditions are part of the trigger. Read the startup output after changing either the variable or the upstream definitions.

## What developers can see

On the developer side, the Claude Code VS Code extension added the spend limit of a Claude apps gateway to Account & usage. Developers behind the gateway can look up the limit there. The same release gave VS Code an "Open folder" button for a Remote Control session that ran in another folder on the same computer.